An uploaded CSV of sales and stock is enough to get a reorder plan from Anthropic's Small Business plugin, and so is a Shopify or Square connection. Owners who also connect QuickBooks, a mail tool (Gmail or M365), Calendar, or NetSuite get a deeper version of the same workflow. The skill with this set of inputs and add-ons is named `restock`.